When the model asks the browser toolset to open a page or upload a file, the Anthropic TypeScript SDK does not pass the call straight to the developer's driver. A `navigate` call first goes through the developer's `urlPolicy`, and a `file_upload` call first goes through the developer's `filePolicy`. After that, every call to the beta `browser_toolset_20260801`, including clicks and screenshots, passes one more developer-written step before the driver sees it. That final step, run on all members, is `confirm`.